**`node_modules` paths in plugin commands**

A path inside the plugin's `node_modules` folder, when named by a command in a hook, skill `` !`…` `` line, or script, is flagged by the Claude plugin directory's scan as **Installs code in a way the directory can’t check**. An organization with Verified status sees a new plugin refused for it, and also an update that adds it. Two fixes work. Copy the file into the plugin, or run the package through `npx -y` at the version recorded in `package-lock.json`:

```bash
npx -y <package>@1.2.3
```